The `STATES.md` checklist in the `anthropics/healthcare` fraud-detection skill flags carve-outs, meaning policy areas that fall outside a state's main Medicaid manual index. Pharmacy is carved out to a pharmacy benefit manager (PBM) in Idaho, at idaho.fhsc.com, and in Wyoming. Wyoming's home- and community-based services (HCBS) waivers are published on health.wyo.gov. In Alaska, HCBS/PCS falls under DSDS and is not on the billing-manual index.